# Worked example: one task from creation to result under SEP-1686

This walk-through follows SEP-1686, the Model Context Protocol (MCP) proposal created 2025-10-20 that records the experimental tasks feature of the `2025-11-25` specification. Later protocol changes are not reflected in it. The requestor sends the request and the receiver handles it.

**1. Create.** The requestor places a `taskId` under `modelcontextprotocol.io/task` in `params._meta`. It MAY add `keepAlive`, which states how long after completion it wants the results kept.

```json
{
  "jsonrpc": "2.0",
  "id": 1,
  "method": "some_method",
  "params": {
    "_meta": {
      "modelcontextprotocol.io/task": {
        "taskId": "786512e2-9e0d-44bd-8f29-789f320fe840",
        "keepAlive": 60000
      }
    }
  }
}
```

**2. Receive the signal.** After creating the task, the receiver MUST send `notifications/tasks/created`, telling the requestor that polling can begin. The ID travels under the `modelcontextprotocol.io/related-task` metadata key, and the parameters hold nothing else.

**3. Poll.** A `tasks/get` request passes `taskId` in `params`. The proposal's example response is:

```json
{
  "jsonrpc": "2.0",
  "id": 3,
  "result": {
    "taskId": "786512e2-9e0d-44bd-8f29-789f320fe840",
    "keepAlive": 30000,
    "pollFrequency": 5000,
    "status": "submitted",
    "_meta": {
      "modelcontextprotocol.io/related-task": {
        "taskId": "786512e2-9e0d-44bd-8f29-789f320fe840"
      }
    }
  }
}
```

**4. Fetch.** For a completed task, the requestor sends `tasks/result`, again with `taskId` in `params`. In the proposal's example, the response holds a `content` array with one text item reporting the weather in New York, along with `"isError": false`.

Only step 1 uses the `modelcontextprotocol.io/task` key. The example requests and responses for `tasks/get` and `tasks/result` all name the task in `_meta` under `modelcontextprotocol.io/related-task`.